An organization under zero data retention, either Legacy ZDR or the beta EFS ZDR (Enterprise Frontier Safeguards), may find that the Claude API rejects certain Messages API calls that use message threads. The block applies to some, not all, `/v1/messages` requests containing `thread`. Removing `thread` and supplying the entire conversation in the request is the fix. A rejection of this kind arrives as a `400` with the error `thread_unsupported_request`.